An operations manager at a furniture retailer has taken over the shared inbox from a colleague who left. She isn't sure which messaging accounts feed into it, and she wants the missing ones added.

The Shopify Customer Support by Chatway plugin for Claude includes a skill for this, chatway-connect-channels. Its listing says that it connects WhatsApp Business, Facebook Messenger, Instagram and email to a Chatway inbox. Two of its described steps match her problem directly. It checks which channels are already connected, which tells her what the previous setup left in place. It also explains each channel's requirements, so she can see what WhatsApp Business, Messenger, Instagram or email needs before she adds it to the Chatway inbox.